In a Python script for a bike shop's repair desk, a developer has defined a note-writing function for the agent but can't tell where the rule for checking its calls belongs. With Claude Managed Agents (beta), the function is a custom tool, a single entry in the `tools` list, and the `permission_policy` key goes at the same level as `name`, `description` and `input_schema`.

```python
agent = client.beta.agents.create(
    name="Repair Desk Agent",
    model="claude-opus-5-6",
    tools=[{
        "type": "custom",
        "name": "add_ticket_note",
        "description": "Add an internal note to one support ticket and return the note ID.",
        "input_schema": {
            "type": "object",
            "properties": {
                "ticket_id": {"type": "string"},
                "note": {"type": "string"},
            },
            "required": ["ticket_id", "note"],
        },
        "permission_policy": {"type": "auto"},
    }],
)
```

Here `auto` lets the server allow, deny or ask about each call. The shop's application runs the tool, so it must check every call's outcome, and its SDK should be the latest version, before this policy is set.